**Q: Sandbox blocks writes to `.claude` in my launch folder, fine. But I assumed directories I add to a Claude Code session were exempt. Are they?**

Not since Claude Code 2.1.325 (November 13, 2026). That release extended the protection the launch folder already had: the sandbox began refusing sandboxed writes to `.claude` settings, skills, agents, commands and hooks in added directories too.

Git can run into protected files as well. The same release added a note for Claude for the case where a sandboxed `git checkout`, `git stash` or autostash pull can't update protected files, such as those in `.claude`, so Claude is told when that happens.